**Q: I've built a few agent workflows myself, so I'm curious: by the time the S&P Global earnings preview writes its report, can't Claude just rely on what it saw earlier in the conversation?**

A: No, the skill rules that out. In `earnings-preview-single`, part of the S&P Global plugin in Anthropic's `anthropics/financial-services` repository, Claude saves raw tool results to intermediate files in `/tmp/earnings-preview/` during research. Before generating the HTML report in Phase 7, it must read every one of those files back into context with `cat` commands. The skill treats the files, not memory of the earlier conversation, as the single source of truth for every number, quote and source URL in the report. It also warns: "If you skip reading the files, the report WILL contain errors."